**Finance wants every billing line for Claude Opus 4.7 in one table. Got it?**

All rates are per million tokens (MTok):

| Item | Price |
| :--- | :--- |
| Input | $5 |
| Output | $25 |
| Cache write, 5-minute | $6.25 |
| Cache write, 1-hour | $10 |
| Cache read | $0.50 |
| Batch API | 50% off input and output |

The three cache rows belong to prompt caching. Writes cost more than ordinary input, and reads cost a tenth of it on Claude Opus 4.7; that read rate differs on other Claude models.

As a worked example, 4 million uncached input tokens and 1 million output tokens come to $20 + $25 = $45. Sent through the Batch API, the same volume costs $22.50.